The memory section of Settings in Claude shows what Claude's memory holds, and the user can both read and edit it there. Memory is the set of notes that Claude takes on what a user says and brings into later chats. To review it, open Settings and find the memory section. Anyone who can't locate it can ask Claude in a chat where it is.